**Token cap for Claude Desktop users on third-party inference: which keys?**

Three managed-configuration keys cover it in Claude Desktop on 3P, and they are grouped in the Limits category. `inferenceMaxTokensPerWindow` appears in the app as "Max tokens per window". `inferenceTokenWindowHours` appears as "Token cap window". `inferenceTokenWarningPercent` appears as "Token limit warning".

All three begin with `inference`, like many Connection keys, but you will find them under Limits next to the session retention keys. Each one works with the Admin Console. Managed-configuration keys can also be set in an MDM profile or the local configuration file, or returned from a bootstrap server, unless a key is labelled otherwise.